The tool use system prompt is a special system prompt that the Claude API includes automatically when a request uses `tools`. It enables tool use for the model. Its tokens are added to the normal input and output tokens when the total cost of the request is calculated. The size varies by model and by `tool_choice`, with one count for `auto` or `none` and another for `any` or `tool`. If no `tools` are provided, a tool choice of `none` uses 0 additional system prompt tokens.